Over a year, Keoni, a composer building his first RPG Maker MV game, has added add-ons for battles, menus and lighting. Since the latest one went in, something feels off. He suspects that two of them clash or sit in the wrong sequence, and he no longer remembers what half of them are for.

The `/plugin-audit` command answers both concerns. It belongs to Living World Kit Lite for RPG Maker, a Claude marketplace plugin by oasis-b, and the plugins it examines are the ones in the RPG Maker project's own list.

```
/plugin-audit
```

As the listing describes it, the command checks the plugin list of the RPG Maker project for order problems and conflicts, and summarizes what each plugin does. The check speaks to Keoni's suspicion about clashes and sequence, and the summaries remind him what each forgotten entry does.